Dmitri, a DevOps lead at an online retailer, wants Claude Code settings to depend on which group a developer belongs to rather than one set for everyone. His draft request passes the new setting as a bare word, `"mode": "rbac_groups"`.

That shape is wrong. In the Claude API endpoint Update Claude Code Managed Settings Configuration, the optional `mode` body parameter is an object with a `type` field. It takes one of two forms: `{"type": "organization"}` or `{"type": "rbac_groups"}`. The corrected call:

```bash
curl https://api.anthropic.com/v1/organizations/claude_code/managed_settings/configuration \
    -H 'Content-Type: application/json' \
    -H 'anthropic-version: 2026-10-21' \
    -H 'anthropic-beta: ce-claude-code-managed-settings-2026-10-06' \
    -H "Authorization: Bearer $ANTHROPIC_API_KEY" \
    -d '{"mode": {"type": "rbac_groups"}}'
```

Because `mode` is optional, a request that only reorders groups can leave it out. This Claude Code Managed Settings API is in beta, serves Claude Enterprise organizations only, and needs an organization-level Admin API key with the `write:claude_code_managed_settings` scope.